etoro is a multi-asset social trading and investing platform built to open up the global markets, and millions of people across 75 countries use it. A single etoro account gives a customer access to trading, investing, wealth management, and neo-banking. Anthropic's customer case study on etoro classifies it as a large financial services company in the EMEA region and lists Claude Code as the product it uses.